Gareth, an IT administrator at a design agency, has been asked to roll out Claude Code to a small engineering group. He's staring at an empty settings file, unsure how a sensible configuration is usually laid out, and has begun stitching one together from snippets that coworkers sent him.

He doesn't have to start from nothing. The anthropics/claude-code repository on GitHub includes starter Claude Code settings configurations for common deployment scenarios, found here:

https://github.com/anthropics/claude-code/tree/main/examples/settings

These files are meant as starting points rather than finished policies. Gareth can look through them, pick the configuration closest to his group's deployment, copy it, and adjust it to fit what his engineers need before distributing it.